For a community theatre, a volunteer is writing a standalone Ruby script, with no web framework around it, that sends the season's stage-lighting plan to Claude. The plan is a PDF on the laptop, and the volunteer wants to know what belongs at the top of the script.

Uploading from disk to the Claude Files API with the Anthropic Ruby SDK relies on `Pathname`, an object that represents a file location. The script loads it with `require "pathname"` before calling `client.files.upload`:

```ruby
require "pathname"

file = client.files.upload(
  file: Anthropic::FilePart.new(Pathname("lighting-plan.pdf"), content_type: "application/pdf")
)
```

Dropping `Pathname` and passing the bare string is not a shortcut, because the SDK would upload the characters of the string as the file's contents instead of opening the file. The Files API is out of beta, so no header is required, provided the SDK is version 1.64.0 or later.